**Pausing other customers' refreshes**

Pausing is the safeguard in Linked billing (Claude Platform OAuth, beta) against a possible fault at `auth.claude.com`. It applies when a lost network connection, a `5xx` or a timeout has made you stop refreshing one customer.

1. Pause refreshes for your other customers.
2. Refresh a single customer.
3. Act on the result: new tokens mean resume the rest, `invalid_grant` means try a different customer, and anything else means stay paused and handle that failure by its own rule.